**The legacy cost report in the Claude API**

An organization that pays for Claude API usage can retrieve its spending with Get Cost Report, `GET /v1/organizations/cost_report`. The endpoint reports costs in USD and aggregates them into daily buckets. It is a legacy endpoint that belongs to the legacy Usage and Cost API. A new integration should call `GET /v1/organizations/analytics/cost` in the Usage and Cost Analytics API instead, and an integration already built on the legacy API can be migrated.

The unit of the report is the time bucket, an interval over which costs are summed. The optional `bucket_width` query parameter sets the size of that interval, but `"1d"` is both its default and its only accepted value, so every bucket covers one day.

Two timestamps in RFC 3339 format select the buckets. `starting_at` is required, and the response contains buckets that start on or after it, each snapped to the start of the minute, hour or day in UTC. `ending_at` is optional and restricts the response to buckets that end before it.

The response is a `BetaCostReport` object. Its `data` array holds the buckets oldest first, one for each `bucket_width` interval. A day on which the organization spent nothing is not skipped: its bucket is present with an empty `results` list. Every bucket carries its own boundaries, with `starting_at` inclusive and `ending_at` exclusive. A bucket with `starting_at` of `"2025-08-01T00:00:00Z"` and `ending_at` of `"2025-08-02T00:00:00Z"` therefore covers August 1 in UTC, and the instant of midnight on August 2 belongs to the following bucket.